**429 Too Many Requests during the daily Security posture check**

A 429 response is something the daily Security posture check must handle, alongside pacing its Compliance API calls. When an organization's calls keep failing after your retries, mark it as not read for that run and do not interpret the failure as a change. Such a run is neutral for any Look into verdict (a mismatch normally acted on only when it repeats): it does not count toward the wait, and it does not start the wait over.